A heating and cooling contractor's developer tried pasting a credential into a text editor on the new machine for Claude's service-history tools, then wasn't sure that the file or its permissions were right.

On a Docker Compose host added to a Claude Enterprise MCP (Model Context Protocol) tunnel, the connect token from an Owner or Primary Owner belongs in `data/connect-token`. This subshell, run from the deployment directory, prompts for the token and writes it:

```bash
(
  sudo -v && printf 'Connect token: ' && read -rs TOKEN; echo
  [ -n "$TOKEN" ] && printf %s "$TOKEN" |
    sudo install -m 0400 -o 65532 -g 65532 /dev/stdin data/connect-token &&
    sudo ls -l data/connect-token
)
```

The file is written only when the token isn't empty, with mode `0400` and owner and group `65532`. She then reads the listing at the end, which should show the current time and a size above zero.